Some `plugin_installation_preference_updated` activities in Anthropic's Compliance API (`GET /v1/compliance/activities`) give a plugin's name and marketplace but no identifier for it. That can happen when the plugin could not be found, such as after it was deleted, or when the activity is older than the identifier field. Where it is filled in, the identifier points to whichever plugin held that name in that marketplace at the time of the admin's change. The field is `plugin_id`.